**Briefing: plate reader and ELISA data as flat tables**

Anthropic's Bio-Research plugin contains the instrument-data-to-allotrope skill, whose flattening guide shows how plate reader results in ASM, a hierarchical JSON format, become CSV. The simplified input describes three wells on one plate:

```json
{
  "plate-reader-aggregate-document": {
    "plate-reader-document": [{
      "measurement-aggregate-document": {
        "plate-identifier": "ELISA_001",
        "measurement-document": [
          {"well-location": "A1", "absorbance": {"value": 0.125, "unit": "mAU"}},
          {"well-location": "A2", "absorbance": {"value": 0.892, "unit": "mAU"}},
          {"well-location": "A3", "absorbance": {"value": 1.456, "unit": "mAU"}}
        ]
      }
    }]
  }
}
```

The output has one row per well:

```csv
plate_id,well_position,absorbance,absorbance_unit
ELISA_001,A1,0.125,mAU
ELISA_001,A2,0.892,mAU
ELISA_001,A3,1.456,mAU
```

`plate-identifier` supplies `plate_id`, `well-location` supplies `well_position`, and the absorbance object is divided between `absorbance` and `absorbance_unit`. The plate name is stored once in the JSON but appears three times in the CSV, which reflects the guide's core principle: a measurement is a row, and metadata is repeated per row.

The standard column set for plate reader / ELISA data is wider than this example. In order, it lists `plate_id`, `well_position`, `sample_type`, `sample_id`, `absorbance`, `absorbance_unit`, `concentration`, `concentration_unit`, `dilution_factor`, `cv_percent`, `analyst`, `measurement_datetime` and `instrument_serial_number`.

Time series and spectra, which the guide calls data cubes, require special handling. One option expands them so that every point is a row, with columns such as `sample_id,time_seconds,absorbance`. A second uses wide format, where measurements become columns such as `abs_0s,abs_60s,abs_120s`. The third keeps a JSON array inside a single cell, which some systems support.